**Five mistaken assumptions about self-hosted Claude Managed Agents on Kubernetes**

**"Helm will set up PostgreSQL too."** It won't. The release archive has two Helm charts, `cma-server` for the namespace `cma-server` and `cma-sandboxes` for the namespace `cma`. Together they run the whole stack on the cluster, but the database belongs to neither of them.

**"It only works on GKE."** Anthropic's walkthrough begins with an empty Google Kubernetes Engine (GKE) cluster and ends with a session running a tool in a sandbox pod. Other kinds of cluster go through the same steps. What changes are the cluster prerequisites and a few chart values.

**"The images can carry any tag."** You build `cma-server-image`, `cma-dispatcher`, and `cma-sandbox` yourself and push them to a registry that the cluster can pull from. Both charts expect the tag to be the release's version, which follows the `v` in the archive's name, such as `1.2.3`. The registry path goes in the chart value `image.registry`.

**"A clean install means the values file is complete."** The server chart installs even when `cma-server-values.yaml` has no top-level `release` line. The cost appears afterward, when the chart refuses `helm upgrade`, even for a change to a single setting. Add the line before installing, using the same version as the image tag:

```yaml
release: 1.2.3
```

**"If the first install fails, rerun the command."** A failed first `helm install` has to be cleared with `helm uninstall` for that release. Only after that should you install it again.